**Measuring tokens and identifying requests in the Anthropic Python SDK**

A token count for a Claude API request can be obtained at two moments with the Anthropic Python SDK. Before a request goes out, `client.messages.count_tokens()` takes a model and a list of messages and returns an object whose `input_tokens` attribute holds the count. After a request completes, the response carries a `usage` property with the exact figures for that call, covering both input and output tokens.

```python
from anthropic import Anthropic

client = Anthropic()
messages = [{"role": "user", "content": "Hello, world"}]

count = client.messages.count_tokens(
    model="claude-opus-5-6",
    messages=messages,
)
print(count.input_tokens)

message = client.messages.create(
    max_tokens=1024,
    messages=messages,
    model="claude-opus-5-6",
)
print(message.usage)
print(message._request_id)
```

Printing `message.usage` produces output in the form `Usage(input_tokens=25, output_tokens=13)`, with numbers that depend on the request.

The same response object also identifies the call that produced it. Most SDK methods, `client.messages.create()` among them, return an object with a `_request_id` property, which the SDK fills in from the `request-id` response header. A value looks like `req_018EeWyXxfu5pfWkrYcMdjWG`, and it belongs in any report about that request that you send to Anthropic.

The leading underscore on `_request_id` does not mark it as internal, because this property is public. It is an exception to the SDK's naming rule: other properties, methods and modules whose names begin with `_` are private unless they are documented otherwise.